**Q: Say a pulmonary note lists two different FEV1 values. Which one does Anthropic's clinical-note-extract skill pick, and will I find out there were two?**

A: The schema's `description` for that variable decides first. In the clinical-note-extract skill in the anthropics/healthcare repository, when a note holds conflicting candidates for a variable, the skill emits the one that the `description` selects. A description that says "post-bronchodilator" would point to the post-bronchodilator FEV1. When the description does not settle the conflict, Claude is told to emit the most recent or most specific candidate and to add a `flag` that notes the conflict and includes both spans, meaning the verbatim text of each value from the note.